Oluwaseun writes help articles for a software product and is setting up a coding agent to assist with simple jobs in a browser. He has no plans to profile page speed or hunt memory problems, and he wonders whether a full set of debugging instruments is more than his work calls for.

Chrome DevTools MCP, the Claude marketplace plugin that lets a coding agent control and inspect a live Chrome browser, has an option for cases like his. It offers a slim mode for lighter, basic browser tasks. The plugin as a whole provides 29 tools spanning browser automation, performance profiling, network analysis and debugging. Since Oluwaseun's needs are basic, slim mode is the option that the plugin's listing describes for that kind of use.